Why would Claude reason before its third reply in a chat and answer the fourth with no thinking at all? Mixed conversations like this are normal on the Claude API, because Claude does not think on every request. The choice of whether to think is made by Claude separately for each request. This per-request behavior is called adaptive thinking.